A cluster or a host: those are the two places where one install of the tunnel software for claude.ai can run. If the target is Kubernetes, the deployment uses Helm; if it's a Linux host, the deployment uses Docker Compose. In both cases, setup goes past starting containers and includes a test tool call against the private Model Context Protocol (MCP) server. What gets deployed is the MCP tunnel stack for Claude Enterprise, which an infrastructure team runs with tokens that an Owner creates.